"Absent is not zero" is a Claude for Manufacturing rule, kept in `absent-is-not-zero.md`, that applies to the plugin's live dashboards. When a day's export did not land, that day is stored with `data_complete: false`, and the trend shows a gap for it rather than a zero plotted as if the line had stopped. A metric that could not be computed is null in the record and left blank in the chart.